**Our Zoom app works and we'd like it listed publicly. What stands between us and being live on Zoom's Marketplace?**

A review and an approval, as part of a five-step process. The Zoom plugin, a partner-built Claude plugin in Anthropic's knowledge-work-plugins repository, describes publishing to the Zoom App Marketplace this way in its Marketplace reference:

1. Complete the app configuration.
2. Submit the app for review.
3. Address feedback.
4. Get approved.
5. Go live.

Configuration comes first, before submission. In the Marketplace portal, app configuration consists of the App Credentials, Scopes, Feature and Activation sections. After you submit, you address the feedback, and approval comes before the app goes live.